**The slice as the unit of decision**

The slice is the set of test conversations replayed against the Claude API to measure preserved-thinking fixes on models such as Claude Fable 5.2, where editing earlier history invalidates later `thinking` blocks. It is the unit for keep-or-revert decisions. A fix is never kept or reverted because of one conversation's swing. The replay probe is re-run on the same slice, and the share of conversations with a break and the first-break turn are compared with the previous kept state.